Detaching a workspace from an organization's federation rule needs two IDs, which appear in the request DELETE /v1/organizations/federation_rules/{federation_rule_id}/workspaces/{workspace_id}. The URL puts the rule ID first, but the Anthropic Python SDK call leads with the workspace ID and accepts the rule ID only by keyword. Listing or adding a rule's workspaces, with `list` or `add`, starts with the rule ID instead. The response type is `WorkspaceRemoveResponse`, and the method is `remove` on `client.organization.federation.rules.workspaces`.

```python
# client: SDK client
removed = client.organization.federation.rules.workspaces.remove(
    workspace_id, federation_rule_id=federation_rule_id
)  # WorkspaceRemoveResponse
```